A C# developer at a coworking space booking assistant copied two field names from a colleague's notes, `safeguards_storage` and `transcripts_storage`, and can't find them spelled that way in her SDK. She is attaching a client's own bucket to its linked workspace (a Claude Platform workspace tied to one customer's user profile) to turn on Enterprise Frontier Safeguards (EFS) through the Admin API.

The fields exist, with casing that depends on the SDK language:

| Field | Java, PHP | C#, Go |
|---|---|---|
| `safeguards_storage` | `safeguardsStorage` | `SafeguardsStorage` |
| `transcripts_storage` | `transcriptsStorage` | `TranscriptsStorage` |

In C# she sets `SafeguardsStorage` and `TranscriptsStorage`, both to the same bucket, in the single request that also turns off Anthropic Human Review. A Go service would spell them as she does, while a Java or PHP service would start each name with a lowercase letter.